Machines where no one ever types a plugin command would go uncounted if usage numbers were sent only on commands. To count them once, the operating system, python and path numbers are sent at the start of a session, a single time for each plugin version on each machine. Within the telemetry of the Code Modernization plugin for Claude Code, that session-start report is the only one that goes out without the plugin actually being used.